Marisa runs IT for a regional insurance broker whose staff want Claude in their inboxes. Her company's policy does not permit consenting to a third-party multi-tenant application, so she cannot approve the standard admin consent link.

Claude for Outlook, the add-in that brings Claude into the Outlook inbox and calendar, has a route for this case. Marisa can register a single-tenant application in the Microsoft Entra admin center and have the add-in use it instead of Anthropic's application. She grants that application the Microsoft Graph permissions and adds its client ID to the add-in's manifest file as `graph_client_id`.

The data flow is identical, and the Graph token stays in each user's Outlook client either way. What changes is ownership: approval and Conditional Access policy live entirely under an application that her organization owns. The add-in is generally available on Pro, Max, Team, and Enterprise plans, and through third-party platforms.